**Telling human attestation changes from automatic ones**

*New to the Compliance API here. I see `org_security_control_attestation_updated` in the Activity Feed. What does it cover, and how do I know whether a person did it?*

That activity concerns your organization's attestation for a security control, the value recorded for it on the Security posture page. It records that someone recorded the attestation, changed it, saved it again, or cleared it, or that the attestation ended automatically. To see who was responsible, read the `actor`. A person's change carries a `user_actor`, as in this excerpt:

```json
"actor": {
  "type": "user_actor",
  "email_address": "priya@example.com",
  "user_id": "user_01WxYzAbCdEfGhJkMnPqRsTu",
  "ip_address": "192.0.2.34",
  "user_agent": "Mozilla/5.0..."
}
```

An automatic change, such as one whose `action` is `lapsed`, carries a `system_actor` instead.